**Text that was edited out of a memory but remains in a snapshot**

Snapshots in a Claude Managed Agents (beta) memory store are immutable, so text an agent wrote by mistake can still be read in the memory version that captured it. A developer can blank that version's `content` along with its `content_sha256`, `content_size_bytes` and `path`, leaving the actor and timestamps in place to show who made the change and when. A `POST` to `/v1/memory_stores/{memory_store_id}/memory_versions/{version_id}/redact` does this, and the operation is called RedactMemoryVersion.